During a rollback of a call center's refund-handling plugin, the script received a server error and logged "rollback did not happen." Agents, however, were already on the older build.

After any `5xx` from `POST /v1/organizations/plugins/{plugin_id}` in the Claude Enterprise Plugins API, the served version might have changed. The request is safe to repeat, so the script should retry with backoff, up to a limit the developer sets. Before stopping, it should fetch the plugin and read `served_version_id` to learn what members receive. In the Python SDK:

```python
client = anthropic.Anthropic()

plugin = client.organization.plugins.retrieve("plugin_01Hq3vX8kZcN2mB7pR4tY9wL")
print(f"served_version_id: {plugin.served_version_id}")
```

A `503` is usually a temporary failure, such as a content scan result that is unavailable. If the `503` persists, choose another version or contact support.